Every quarter, the two maintainers of a board-game rules helper sweep through their Rust dependencies and raise the version numbers. They sort the updates into "safe to merge" and "needs a look", and small version steps usually go in the first pile. This time the list includes the crate that talks to Claude.

The `anthropic` crate belongs in the second pile. Anthropic's Rust SDK is in beta, and during the beta a minor release can change its interface. A step from 0.1 to 0.2 is an example, so code written for one minor version may need edits for the next.

After such an upgrade, the installed crate's source under `~/.cargo/registry/src/` is the place to compare against: `api.md` lists every method, and `examples/` holds complete programs.